To fill a "choose your assistant" menu in a screenwriting app, a Python developer scrapes model names from a web page. Amazon Bedrock can report its Claude models itself through Boto3, the AWS SDK for Python. The client is created for the service named `bedrock`, and the call filters by provider:

```python
import boto3

bedrock = boto3.client(service_name="bedrock")
response = bedrock.list_foundation_models(byProvider="anthropic")

base_ids = [summary["modelId"] for summary in response["modelSummaries"]]
print(base_ids)
```

The response holds a list under `modelSummaries`, and the `modelId` of each entry is a base model ID, in the style of `anthropic.claude-sonnet-5-5` for Claude Sonnet 5.5. Those values need a prefix before use. Calling a model takes an inference profile ID like `global.anthropic.claude-sonnet-5-5`, and most AWS regions return HTTP 400 for an unprefixed base ID.